**I've used plenty of REST APIs, so I take `POST /phone/roles` in Zoom Phone to be a plain "create role" call. True?**

Not as Zoom lists it. In the Zoom Phone API, `POST /phone/roles` is summarized as "Duplicate a phone role", and its operation ID is `DuplicatePhoneRole`. GET on the same path lists phone roles (`ListPhoneRoles`).

A single role is addressed at `/phone/roles/{roleId}`, which accepts three methods. GET returns role information (`getRoleInformation`), PATCH updates the role (`UpdatePhoneRole`) and DELETE removes it (`DeletePhoneRole`). These entries come from the Phone Roles tag in the Phone reference of the Zoom plugin in Anthropic's knowledge-work-plugins repository, which mirrors Zoom's official API Hub OpenAPI document and uses the base URL `https://api.zoom.us/v2`.